**Q: We're taking an approved drug and giving it by a different route. I assume Anthropic's clinical-trial-protocol skill treats that as a generic?**

No, a new route sends it to the 505(b)(2) track. The pathway decision in this skill, from the anthropics/healthcare repository, sorts a drug or biologic into one of four FDA research tracks. Only a generic of an approved drug goes to the ANDA (Abbreviated New Drug Application) track. A modified approved product, meaning a new dose, route, indication or formulation, goes to 505(b)(2). A new chemical entity follows the NDA (New Drug Application) track, and a biologic follows the BLA (Biologics License Application) track. The skill's README warns that its output is preliminary and does not constitute an official FDA determination.